Omar, a freelance translator, clicked a **Connect to Claude** button in an email from his glossary-software vendor. He was asked to sign in, a form appeared already filled out, and he closed the tab, worried that the click had given the vendor access.

He had followed a custom connector install link. A custom connector is an MCP server added to Claude by URL, without Anthropic review. When a user follows such a link, claude.ai opens the **Add custom connector** dialog with the name and URL prefilled and shows a notice that the values came from an external link. A signed-out user signs in first and then sees the dialog.

Nothing was added, because Omar never confirmed. Install links only prefill the form: they don't bypass the user's review or grant the server any permissions the user hasn't confirmed. To use the glossary, he reopens the link, checks the name and URL, and confirms.